**What is august in the Claude plugin marketplace?**

august is a connector listed in the Claude plugin marketplace under the tagline "Understand your users with august Digital Twins". Its listing says that august builds digital twins of a company's users. A digital twin here is a stand-in for a real person, trained on the company's own data to think, decide and respond the way that person actually would. That description of how the twins behave is august's own claim. Once the twins exist, the connector brings them into Claude, where a team can put questions to them through one-on-one interviews, focus groups or surveys.